**When to register the native bridge for Zoom Virtual Agent**

Registering the bridge between JavaScript and native code comes second in Zoom's mobile Virtual Agent samples: the code first waits for a readiness event. According to the samples validation in the Zoom plugin's virtual-agent skill, both zoom/virtual-assistant-android-sample and zoom/virtual-assistant-iOS-sample confirm this ordering. The Zoom plugin is a partner-built Claude plugin for planning, building and debugging Zoom integrations. The event that the samples wait for is named:

```
zoomCampaignSdk:ready
```